For installable plugins, the skills README in Anthropic DevRel's anthropics/claude-code-playground sends readers to a separate GitHub repository. The skills kept in the playground's own `skills/` directory sit outside the official plugin marketplace and are shared as-is. The location the README gives for plugins that can be installed is anthropics/claude-plugins-official, found at https://github.com/anthropics/claude-plugins-official.